The maintainer of a competitor-pricing tracker has Claude read vendor pages from links. Looking through example code, she sees several date-stamped names for the page-reading tool and wonders which to use.

Those names are the four versions of the web fetch tool on Claude Platform, given as the tool's `type` in a Messages API request. `web_fetch_20250910` does basic fetching. `web_fetch_20260209` offers dynamic filtering only, meaning that Claude can write and run code to trim fetched content before it enters the context window. `web_fetch_20260309` provides dynamic filtering and cache bypass. The latest, `web_fetch_20260318`, supports dynamic filtering and adds response inclusion control for agentic workflows.

Dynamic filtering works with Claude 4.6 and later models and with Claude Mythos Preview. To use the newest version, she declares it this way:

```json
{"type": "web_fetch_20260318", "name": "web_fetch"}
```